`claude_docs` is the `artifact_type` value that marks a Claude Docs document in the Compliance API for Claude Enterprise. Such documents are listed separately, by the List code artifacts endpoint. Two fields on a Claude Docs entry have fixed contents: the `versions` list has nothing in it, and `published_version_id` is `null`.